Inheritance is the default when a session in Claude Managed Agents (beta) customizes its agent: a setting the request says nothing about keeps the value held by the referenced agent version. A developer therefore sends only the fields that should differ. Those can be the model, the system prompt, the tool list, the MCP servers or the skills. Inside the `agent_with_overrides` object, which is passed as `agent` at session creation, they are named `model`, `system`, `tools`, `mcp_servers` and `skills`.